**Q: Writing a test fixture for my Claude browser executor. A click fails and a `type` call follows it in the same turn. What should the two results look like?**

Both have `is_error: true`, but their text differs. Under the Claude API's browser use tool (`browser_toolset_20260801`), the failed block gets your own description of what went wrong. Every later block in that turn is not run and gets one exact sentence:

```json
[
  {
    "type": "tool_result",
    "tool_use_id": "toolu_01D7FLrfh4GYq7yT1ULFeyMV",
    "toolset_name": "browser",
    "is_error": true,
    "content": "Error: could not click ref_3"
  },
  {
    "type": "tool_result",
    "tool_use_id": "toolu_01Ez4kLb1nQ2vXo8sJ9pWm3c",
    "toolset_name": "browser",
    "is_error": true,
    "content": "Not executed: an earlier action in this turn failed."
  }
]
```

Assert on the second string verbatim, and assert that the typing never reached the browser.